# Questions and Answers for Reviewing Zoom Meeting SDK Code

These answers follow the singleton hierarchy guide for the Zoom Windows Meeting SDK, a document in the partner-built Zoom plugin within Anthropic's knowledge-work-plugins repository. In that guide, services are the root objects, controllers group features by domain, and helpers sit below controllers.

**How many controllers can code rely on outside Windows?**
Fifteen. The guide's total is 35 controllers, of which 15 work across Windows, macOS and Linux. The remaining 20 are Windows only, fall under `#if defined(WIN32)`, and are not available on other platforms.

**What should a reviewer expect around a Windows-only controller?**
When the app targets several platforms, the guide recommends that access to such a controller be enclosed in an `#if defined(WIN32)` guard. Polling, whiteboard and interpretation are among the features it lists as Windows only.

**The code uses `IMeetingSmartSummaryController`. Is that current?**
No. That controller is deprecated, and the guide directs developers to `IMeetingAICompanionController` in its place.

**What about `IMeetingSmartSummaryHelper`?**
It is deprecated as well. Code should call `GetMeetingAICompanionSmartSummaryHelper()` and work with the `IMeetingAICompanionSmartSummaryHelper` that replaces it.

**Which service should contact or presence code start from?**
The guide's path for presence and contacts begins at `IAuthService`. From there the code calls `GetNotificationServiceHelper()`, and on that helper it calls `GetPresenceHelper()`. A reviewer should therefore see two getter calls in that order between the service and the presence feature.